Teaching learners how to engineer optimal prompts within Claude, comprehensively and one step at a time, was the aim of a course that Anthropic published on GitHub. It gives learners many chances to practice writing prompts and troubleshooting them. That course is the Prompt Engineering Interactive Tutorial (anthropics/prompt-eng-interactive-tutorial), which now carries a notice that it is unmaintained because the models it targeted have been retired.